**Questions and answers: running List Mode end to end**

*What sequence does the Common Room prospect skill follow with a list that a seller supplies?*
List Mode, the part of the skill that qualifies supplied emails, LinkedIn URLs or domains, has six steps. Claude reads the list, divides known records from new ones, and looks the new ones up in Common Room's Prospector. It then scores fit, presents the results and saves the approved rows.

*Does every row end up in Common Room?*
No. Saving covers only the rows the seller has approved, and it follows Step 5, the skill's general procedure for saving a list.

*What is a new record built from?*
The row's own email, LinkedIn URL or domain serves as the basis. Where the Prospector lookup returned a match, the Prospector ID can be used to create the record.

*What happens to the best contacts?*
For contacts graded Strong, the highest fit rating, the skill has Claude offer two actions by way of contact-actions: enrolling them, or putting them on a call list.

*How are long lists handled?*
Claude is instructed to take them 25 rows at a time and to report progress.

*Where is there more guidance on building lists?*
The skill's reference file is `references/prospect-guide.md`. Its topics are list-building strategies, object type distinctions, signal-based sorting and filter types.